**Testing the Browser Use Demo without a Streamlit server**

No running Streamlit server is needed to test the interface of Anthropic's Playwright browser automation example, because every Streamlit component is swapped for a mock, a stand-in object. Among the replaced components are `st.markdown`, `st.write`, `st.error`, `st.code` and `st.image`, together with `st.chat_message`, `st.chat_input`, `st.stop` and `st.session_state`. This is the mocking strategy of the Browser Use Demo test suite in the claude-quickstarts repository.